**Comparison: two sample subagents, and how subagents differ from Skills**

Anthropic's guide "Skills explained," dated March 5, 2026, defines two subagents for an example competitive-analysis agent.

| | market-researcher | technical-analyst |
|---|---|---|
| Tools | Read, Grep, Web-search | Read, Bash, Grep |
| When to use | Proactively, for competitive analysis | For technical competitive analysis |
| Where it starts | Authoritative sources (Gartner, Forrester, industry reports) | Public repositories and technical documentation |
| What it examines | Quantitative data (market share, growth rates, funding) and qualitative insights (analyst opinions, customer reviews) | Architecture patterns, technology stack, scalability and performance approaches |
| Final step | Synthesizing trends and patterns | Identifying technical strengths and limitations |
| Closing instruction | Present findings with citations and confidence levels | Focus on actionable insights that inform product decisions |

The market-researcher is described as researching market trends, industry reports and competitive landscape data. Read and Grep appear in both tool lists, while Web-search belongs only to the market-researcher and Bash only to the technical-analyst.

The guide recommends subagents when the need is a complete, self-contained agent that handles a specific workflow independently, and it compares them to specialized employees with their own context and tool permissions. Skills, which are folders of instructions, scripts and resources, are recommended for capabilities that any Claude instance can load and use. Anthropic likens them to training materials that improve Claude at specific tasks across all conversations.

The two can be combined. In Claude Code and the Agent SDK, a subagent can access and use Skills just as the main agent does. To illustrate, the guide describes a python-developer subagent applying a pandas-analysis Skill to transform data by team conventions, while a documentation-writer subagent formats API documentation consistently with a technical-writing skill.